**Expiring fields in the grant-rfp-writer profile**

The grant-rfp-writer skill in Anthropic's Small Business plugin warns that fields in the organization profile that expire will silently disqualify a grant or bid submission if nobody watches them. It names five. SAM.gov registration renews annually, and lapses are common. State charity registrations are annual, per state. Insurance certificates are annual. The audit must be the most recent one, which funders date-check. Among certifications, 8(a) has a nine-year term and HUBZone requires recertification.